**Q: I work in marketing and have never written code. Am I right that Anthropic's trends report expects people like me to build tools with agents?**

You are. Anthropic's 2026 Agentic Coding Trends Report predicts that coding capabilities will "democratize beyond engineering," and marketing is one of the four non-technical teams it names, along with sales, legal and operations. The prediction is that these teams will gain the ability to automate workflows and build tools with little or no engineering intervention or coding expertise. It is the first of the predictions listed under Trend 7, which covers the expansion of non-technical use cases across organizations in 2026.